On bedrock-runtime, Amazon Bedrock's async tools support comes through InvokeModel alone. Converse doesn't offer it, and it isn't available in AWS GovCloud. Async tools let an application tell Claude that a tool call is still running and send the result later. Amazon Bedrock (bedrock-runtime) supports the feature for 13 models: Claude Fable 5.2, 5.1 and 5; Claude Mythos 5.2 and 5.1; Claude Opus 5.6, 5.5, 5 and 4.8; Claude Sonnet 5.6, 5.5 and 5; and Claude Haiku 5.5.